The "No Audio" table in the Zoom plugin's Video SDK troubleshooting reference includes two issues tied to the microphone and speakers. For "Others can't hear me", the possible cause is microphone permission, and the solution is to request mic permission. For echo, the possible cause is speaker feedback, and the solution is to use headphones. The Zoom plugin is a partner-built Claude plugin for building and debugging Zoom integrations.